**What Claude Code shows when a suspended account's login can't be renewed**

A failed renewal of a saved claude.ai login doesn't always produce the `Login expired` message in Claude Code. The cause of the failure decides the wording. If the OAuth service simply rejects the stored refresh token, you get `Login expired · Please run /login`. If the renewal fails because the account has been suspended, Claude Code displays a different error instead, named "Your account is on hold".